Displaying citations next to transcript text is not possible for sessions that ran on users' machines, because Anthropic's Compliance API returns the `text` blocks of local session transcripts with no citation metadata. Showing the session's system prompt is not possible either. What the transcript holds in place of the system prompt is a marker message.